# Two Ways to Send a Message in Zoom Team Chat

Anthropic's knowledge-work-plugins repository on GitHub includes a partner-built Zoom plugin for Claude, and one of its skills is `build-zoom-team-chat-app`, invoked as `/build-zoom-team-chat-app`. The skill is a background reference for Zoom Team Chat. It is meant for use after the workflow is clear, when the work involves user-scoped messaging integrations, chatbot experiences, rich cards, buttons, slash commands or chat webhooks.

Its first lesson, marked as critical, is that Zoom Team Chat offers two integration types and that they are not interchangeable. They differ in whose identity a message carries.

The **Team Chat API** is the user type. A message sent through it appears as sent by a real authenticated user. It requires User OAuth, which means the `authorization_code` flow, and its endpoints belong to the family `/v2/chat/users/...`.

The **Chatbot API** is the bot type. Messages go out under the bot's own identity. The app obtains its token with the Client Credentials grant (`client_credentials`) and posts to `POST https://api.zoom.us/v2/im/chat/messages`. The scope for this API, `imchat:bot`, is added automatically.

Three things therefore follow from the choice of type: the authentication flow, the scopes and the endpoints. The skill states the consequence of a bad choice in one sentence: "If you choose the wrong type early, auth/scopes/endpoints all mismatch and implementation fails." A developer who sets up `authorization_code` and `/v2/chat/users/...` has built for the user type, while one who sets up `client_credentials` and `/v2/im/chat/messages` has built for the bot type.